**Q: I'm tired of attaching my resume and trackers every time I open a new chat with Claude. Any way around that?**

Create a Project in Claude and upload the files once to its Project Knowledge. For career work, that could be your resume, your action tracker and your skills log. Every conversation inside that Project automatically has access to all of them, so you don't re-upload anything or explain the context again.

The access applies to conversations in that Project, so start your career chats there, whether you're tailoring an application or revising your plan.